**Narrowing the list on the server**

Dmitri, an operations analyst at a Claude Enterprise media company, downloads every connected server and then filters in a spreadsheet to find the ones added by URL in September that are still switched on.

List Connectors (`GET /v1/organizations/connectors`), in the beta Connectors API for Claude Enterprise organizations only, can filter for him. Its optional query parameters are `created_at[gt]`, `created_at[gte]`, `created_at[lt]` and `created_at[lte]`, RFC 3339 timestamp bounds that can be combined; `directory_connector_ids[]`, up to 100 directory listing IDs prefixed `mcpd_`; `enabled`, a boolean; and `installation_source`, either `directory` or `custom`.

```bash
curl -G https://api.anthropic.com/v1/organizations/connectors \
    --data-urlencode 'created_at[gte]=2026-09-01T00:00:00Z' \
    --data-urlencode 'created_at[lt]=2026-10-01T00:00:00Z' \
    --data-urlencode 'enabled=true' \
    --data-urlencode 'installation_source=custom' \
    -H 'anthropic-version: 2026-10-21' \
    -H 'anthropic-beta: ce-connectors-2026-09-16' \
    -H "Authorization: Bearer $ANTHROPIC_API_KEY"
```

The pair of bounds selects September, and `custom` keeps connectors not added from a directory listing.